**Q: I tried attaching a customer's bucket to their existing workspace through the Claude Admin API and got back `baa_confirmation_required`. What am I supposed to do with that?**

Create a new linked workspace for the customer in the Claude Console. When you turn on Enterprise Frontier Safeguards (EFS) in an existing linked workspace, which is a workspace tied to one customer's user profile, you normally send a single Admin API request that attaches the bucket and turns off Anthropic Human Review. If that request returns `baa_confirmation_required`, the new workspace replaces that approach. Note where you create it: in this case the place is the Claude Console.